# Timeline: One User's Path Through a Zoom Video SDK for Web Session

The complete working example in the Zoom plugin's video-sdk skill (the partner-built plugin in Anthropic's knowledge-work-plugins repository) orders its calls as follows once the SDK is initialized.

**Joining.** The app awaits `client.join()`. If this user is the first to join, the session begins at this moment. A user whose JWT, the signed token passed to the join call, has `role=1` is the host, and every user must supply a password if the host has set one.

**Right after the join.** The app obtains the media stream from `client.getMediaStream()` and then sets up its event listeners, before any local media starts.

**Local media starts.** The user's own video and audio begin, in that order, and the user's video is rendered. `client.getCurrentUserInfo()` supplies the local `userId`, and `attachVideo()` returns an element that the app appends to the DOM.

```javascript
await stream.startVideo();
await stream.startAudio();

const currentUser = client.getCurrentUserInfo();
const myVideoElement = await stream.attachVideo(
  currentUser.userId, 
  VideoQuality.Video_360P
);
document.getElementById('my-video').appendChild(myVideoElement);
```

**A 500 ms pause.** Before rendering the people who were already present, the example waits half a second so that all participants are loaded.

**Existing participants appear.** The app lists everyone with `client.getAllUser()` and calls `stream.attachVideo()` for each user whose `bVideoOn` is true, skipping the current user.

**Leaving.** A separate function, `leaveSession()`, exits the session with `await client.leave()`.